**`SkillReadBlockedUndecryptableErrorDetails`**

`SkillReadBlockedUndecryptableErrorDetails` is an object type in the Claude platform's Skills API. It is the type of the `details` field on the `skill_read_blocked_undecryptable` error, the HTTP 409 error for a custom skill stored under an encryption key state that the workspace cannot currently decrypt. The object carries an `error_code` field whose value is the string `"skill_read_blocked_undecryptable"`.

```
SkillReadBlockedUndecryptableErrorDetails object
  error_code: "skill_read_blocked_undecryptable"
```